**Q: Inside an OpenShell sandbox, how do I see which policy is in effect?**

Call the sandbox-local policy API, which NVIDIA OpenShell makes reachable at `http://policy.local`. The endpoint you want is:

```
GET http://policy.local/v1/policy/current
```

It returns the current effective policy as YAML. The OpenShell Policy Advisor guide from v0.1.2, which is included in anthropics/claude-quickstarts, has an agent fetch this as the second step of its workflow after a `policy_denied` block, right after reading the denial response body and before drafting a proposal. The same `http://policy.local` address also serves recent denials and accepts policy proposals.